# From overnight run to morning meeting: the daily-production-report sequence

This sequence follows the daily-production-report skill of the Claude for Manufacturing plugin, a reference implementation in anthropics/claude-plugins-official.

**Overnight.** Chain 3, the plugin's unattended batch, emits the report so it exists before the morning meeting. The trigger belongs to the host, not the plugin.

**On emit.** The HTML page is saved to `report-output/morning-report.html`, replacing the previous run's file. The reply names that path in a summary of about 150 words, capped at 200. Without any way to write a file, the whole page is printed in the reply; a request that picks or skips sections gets those sections in the reply in full.

**If it runs again.** The run is idempotent, so a second run for the same production day rewrites that day's report instead of adding another.

**If someone runs the skill alone.** Nothing is published. The Operations Command Center dashboard and the day records are written only by `morning-plant-pulse`, because, in the skill's reasoning, two dashboards with the same numbers set a meeting arguing over which is right. The standalone run closes with *"save it over yesterday's."*

**At the meeting.** Readers meet six parts in order, action first and evidence below: safety blocks, freshness banner, headline figures, today's actions, floor view, and detail tables that collapse but are never removed. Under a title holding only the site and production day, the lockout lines always lead. Any safety-flagged diagnosis record comes next, then the section headed exactly "Blocked — safety status unknown" for diagnosis records kept out of the rankings. The mandatory freshness banner sits directly beneath, not in a footnote, stating which shifts the day holds; with fewer shifts than usual it is not a complete plant day.